Step 3 of the month-end-prep skill, part of Anthropic's small-business plugin, fetches settlement reports from whichever of PayPal, Square, Stripe or Shopify are connected, for the same calendar month that is being closed. It checks the bank feed first. A processor payout that arrives through a bank feed is already a ledger line, so the question is whether that line has been matched. The skill has Claude find unreconciled bank lines that name a processor and list them per processor as action items before any CSV match.